An assistant principal reviewing a three-tier science lesson wants evidence that the support version builds from something students learned earlier and that the extension points toward something they will learn later.

The `k12-lesson-differentiation` skill in anthropics/k12-teacher-skills requires both ends to be named. Working from the lesson materials or Learning Commons Knowledge Graph data, Claude must identify two items. The first is the prior-grade Performance Expectation (PE, an NGSS standard) or disciplinary core idea (DCI) element that the below-level scaffold should route students up from. The second is the forward PE that the above-level extension should preview.

Both are to be named verbatim, and the skill treats omitting either as a critical failure. Claude is told not to use `find_standards_progression_from_standard` here, because that tool returns no data for science standards.